**$1.02 against $0.025 for an effort switch**

Switching effort on a cached 101,000-token conversation cost $1.02 USD on the prompt side when the top-level setting changed and $0.025 USD when the change was per message. For new text, a system prompt edit cost $1.26 USD and a mid-conversation system message $0.026 USD. All four are list prices for one request in Anthropic's October 2026 Messages API test on Claude Fable 5.1, a model on which the system prompt edit can get a 400 error if earlier thinking is sent back.